**Do I need a Zoom Marketplace app before I can run Probe SDK diagnostics?**

No. The Probe SDK environment-variables reference in the partner-built Zoom plugin, which lives in the GitHub repository anthropics/knowledge-work-plugins, states: "Probe SDK does not require Zoom Marketplace credentials for core diagnostics." Under its heading for required `.env` keys, meaning the environment variables that must be set, it lists "None required by the SDK itself." Note the scope of that claim, which covers core diagnostics. The reference does describe some optional keys, such as `PROBE_DOMAIN`, but it calls them app-level conventions and marks every one of them as optional.